A release gate in Claude Code should stop the release when its hook script never gets to decide, either because the script fails to start or because it times out. From Claude Code 2.1.295 onward, a command hook entry gets that behavior from this key and value:

```json
"onFailure": "block"
```

The effect shows plainly on Windows outside WSL. A release gate written as a bash script is unable to start in that environment, so no release gets through while the setting is in place.